**My understanding is that on the below-level handout, the differentiation skill just builds the graphic organizer into the problem with no special heading calling it out. Is that right?**

Yes. For below-tier documents, the `k12-lesson-differentiation` skill in Anthropic's `anthropics/k12-teacher-skills` repository rules out any header, label or aside that distinguishes scaffolded tasks (those carrying a built-in support) from unscaffolded ones. An organizer, an annotation frame or a sentence support simply appears as part of the task layout. A student reading the page therefore finds no wording that marks one problem as the supported one and another as the unsupported one. The instruction is part of the skill's asset-framing rule, under which below-tier pages must not signal reduced expectations to students.